Suppose a Claude Code plugin is installed at both user and project scope, and you uninstall the project copy. Its stored options and secrets stay, and so does its data directory at `~/.claude/plugins/data/<id>/`. The same holds when the remaining installation is in another project. The JSON output doesn't separate this outcome from an actual deletion of the directory: for both, `claude plugin uninstall --json` reports `keptData: false`.